`/privacy-legal:reg-gap-analysis` is a command in the privacy-legal plugin of Anthropic's Claude for Legal repository (anthropics/claude-for-legal). It diffs a regulation against current policy and practice. Another command in the plugin, `/privacy-legal:policy-monitor`, keeps the privacy policy current with practice. As with every Claude for Legal plugin, what these commands return is a draft for attorney review, not legal advice or a legal conclusion.